# Design note: where controls apply in the unified Claude experience

The unified Claude experience (setting name: Chat and Cowork unified) lets a Claude Enterprise conversation continue in a cloud sandbox when a task needs to run code or work with files. Its controls differ according to where an action happens.

**Sign-in.** Members have no separate login. SSO through SAML or OIDC, SCIM provisioning, and tenant restrictions all carry over.

**The sandbox.** Isolation is per conversation: any conversation that needs a sandbox is given its own Anthropic-managed virtual machine. A few idle minutes cause the machine to stop, at which point its disk is kept as an encrypted snapshot. Shell commands and file operations inside the cloud sandbox run without asking for approval.

**Outbound network traffic.** Network egress starts off for Enterprise. Admins pick one of four levels:

- off
- package managers only
- a custom list of domains
- all domains

**Connectors.** Connector policies, namely Blocked, Needs approval, and per-role restrictions, are not enforced from inside the virtual machine. Anthropic enforces them outside the sandbox, on every remote connector call.

**Approval prompts.** Three approval modes are relevant: Skip all approvals, Automatically approve, and Always allow. With all three turned off, Claude asks before it calls a connector or uses a linked computer, which is a member's machine connected through the desktop app. That configuration does not extend prompts to shell and file work in the cloud sandbox, so a security review should not describe it as approval for every action.